When settlement authority is discussed with the client and not with a general counsel or a board, Anthropic's litigation-legal plugin is working from the claimant's point of view. In that view the lawyer drafts and sends demand letters as assertions, uses discovery offensively, and weighs risk through case value, client expectations, contingency economics and exposure under the statute of limitations. An associate at a firm on this side goes to partner review in place of escalating to a general counsel. The cold-start-interview skill in anthropics/claude-for-legal sets these rules as its plaintiff branch.